Video editors rely on a Claude API agent to track down who holds the rights to a song. For obscure tracks it can keep querying catalogs without end, so the developer made the code kill the loop after a fixed number of calls. Now those editors get a blank result.

The cap on calls per task is a crude stop for a loop that never finishes. Code enforces it, and the model can't see it coming. The missing piece is a last-call message: on the turn before the cap, the application tells the model that its next call is its last, so it answers with what it has instead of being cut off.

The cap belongs above what healthy lookups need. Before shipping, the developer should count how many recorded tasks it would have ended and how many of those were answered correctly.